# Decision guide: who supplies the credentials for a Claude connector listing?

A connector directory listing for a remote MCP server can take credentials from the developer or from each customer. The listing's URL option limits the choice.

**You can create one OAuth client for everyone, and the listing uses a Universal URL or Multiple URLs.** Anthropic-held client credentials (`oauth_anthropic_creds`) fit. At submission, open **How users authenticate** in the developer portal and pick **Always required** or **Required when the server asks** under **Authentication requirement**. On the **OAuth sign-in** card under **Authentication methods** (click **Add OAuth sign-in** if it's missing), select **Anthropic-held client credentials** under **OAuth client** and fill in **Client ID**. Then select **Anthropic holds a client secret** under **Client secret** and enter the secret.

**Each customer should bring their own OAuth client.** Use `custom_connection`, available with a Universal URL or a URL pattern but not with Multiple URLs. Claude then asks the customer for the client, so Claude registers none and Anthropic holds none. Customers must be able to create OAuth clients in your product, typically through an administrator acting for the organization. If they can't, choose a Client ID Metadata Document (CIMD) or Dynamic Client Registration (DCR). Weigh how long this choice lasts: if you stop asking for credentials, existing connections keep the ones users entered, and an organization retains the form until no member still has the connector.

**The server expects a value in a request header.** Decide per header. Selecting **Anthropic holds one shared value** lets you enter one value for all organizations, and leaving it unchecked has each person who adds the connector enter their own. A URL pattern listing can't select the checkbox. The values originate with you or those people, never with Anthropic.